**`invalid beta flag` from an LLM gateway**

A bare `invalid beta flag` error tells Claude Code that some `anthropic-beta` value was refused but doesn't say which. Claude Code responds by guessing. If the request carried one of the values it guesses at, the gateway receives the request again without that value. The guess may not resolve the failure. Should the `400` still reach the developer, configure the gateway to name the rejected value, either in the API's `Unexpected value(s)` sentence for the `anthropic-beta` header or after a `capability_rejected: beta_header:` token.